**What should my Go handler literally return so the search output gets cached? I understand the idea but keep fumbling the types.**

With the tool runner (beta) in the Claude Go SDK, the handler is the function that runs when Claude calls your tool. Have it return an `anthropic.BetaToolResultBlockParamContentUnion` whose `OfText` field points to a text block with `CacheControl` set, followed by a `nil` error:

```go
return anthropic.BetaToolResultBlockParamContentUnion{
	OfText: &anthropic.BetaTextBlockParam{
		Text:         fmt.Sprintf("Found 3 documents matching: %s", input.Query),
		CacheControl: anthropic.NewBetaCacheControlEphemeralParam(),
	},
}, nil
```

Here `input` is the handler's typed input argument. This places `cache_control`, the prompt caching marker, on the inner text block. The Go runner does not currently let you set it on the outer `tool_result` block.